Washington's HCA Apple Health billing guides are listed on a single accordion index of 176 dated PDFs, according to the state Medicaid policy checklist in the fraud-detection skill of Anthropic's anthropics/healthcare repository. NEMT (non-emergency medical transportation) is brokered there, and HCBS (home- and community-based services) and personal care fall under DSHS rather than HCA. For Arizona, the checklist lists the AHCCCS FFS (fee-for-service) Provider Billing Manual, with 29 per-chapter PDFs and no standalone lab chapter, and names the AMPM as its coverage-policy companion.